If ASI (artificial superintelligence) showed up tomorrow, Aaron Dignan argued, it would not cancel a streaming subscription by hand in the browser again and again. It would notice the pattern and write code to automate it. He concluded that teams should behave as if such intelligence were already here and reserve the agent for repairing the programmatic part when it fails. Rocket Money, where Dignan is VP of Product & AI, calls this position between the "agent-pilled" and the programmatically stuck "third way engineering."